The **Monthly spend limit** setting in the Claude Console lets an organization choose its own ceiling on Claude API costs, below the monthly cap attached to its usage tier. It appears on the Spend limits page at `platform.claude.com/spending/spend-limits`. Clicking **Adjust limit** or **Set limit** next to it opens the editor, where a new value is entered. That value cannot exceed the current tier's cap, which is $500 USD on Start, $1,000 USD on Build, and $200,000 USD on Scale.